**Q: Code review flagged my line `agent=agent.id` in `client.beta.sessions.create` and said Claude Managed Agents only takes a dict there. Is the reviewer right?**

No, the plain ID string is valid. In the Python SDK, `agent` accepts either the bare ID or a reference object, and the object form adds the agent's version:

```python
# Bare ID
session = client.beta.sessions.create(
    agent=agent.id,
    environment_id=environment.id,
)

# Reference object with the version
session = client.beta.sessions.create(
    agent={"type": "agent", "id": agent.id, "version": agent.version},
    environment_id=environment.id,
)
```

Both forms are pointers. They refer to an agent that `client.beta.agents.create()` made earlier, and that agent object is where `model`, `system` and `tools` are set. Choose the object form when you want the version spelled out in the call.